A wildfire crew supervisor returns for a new season and tries to open Claude for Government with the agency email she used last year. Instead of getting in, she sees a page that says **Account deactivated**, and she asks her administrator whether she needs a new account.

The page means that one of two things is deactivated: her account in Claude for Government, or her entry in the agency's directory. The remedy is for the administrator to reactivate her. If the administrator can't reactivate the supervisor, the next step is to contact the agency's Anthropic representative.